**Q: Can I warm Claude's prompt cache from a batch request without getting an answer back? I figured I'd have to ask for at least one token.**

You can ask for none. In the `params` of a request sent to the Claude API's beta Message Batches endpoint, `POST /v1/messages/batches`, the `max_tokens` parameter has a minimum of `0`, and setting it to `0` populates the prompt cache without generating a response.

```json
"max_tokens": 0
```

Ordinarily `max_tokens` is the maximum number of tokens to generate before stopping. Use `0` on the requests whose only purpose is to fill the cache, and a higher value on any request in the batch from which you want a reply.